**The four marketplace sources**

`manual`, `github`, `gitlab` and `public_git` are the possible sources of a Claude Enterprise plugin marketplace, the container that holds plugins. With `manual`, plugins are uploaded. With any of the other three, plugins are synchronized from a Git repository that the marketplace's owner connected. Synchronization comes with two limits: nothing can be uploaded to such a marketplace, and the Plugins API cannot delete its plugins. The next synchronization would undo either change, so edits belong in the repository.